**My Claude Code subagent's `MEMORY.md` has grown pretty long. I assumed the whole file gets loaded each time it starts. Does it?**

Only the beginning does. For a subagent with memory enabled through its `memory` field, the system prompt carries `MEMORY.md` from the memory directory up to 200 lines or 25KB, stopping at whichever limit is reached first. A file with long lines can therefore hit 25KB before line 200.

The system prompt also tells the subagent to curate `MEMORY.md` when the file exceeds that limit, and it explains how to read from and write to the memory directory. All of this depends on auto memory being on. With it off, the subagent launches without these instructions.